**Where does the ID go when fetching a spend limit increase request?**

*Q: Claude API, Get Spend Limit Increase Request. ID in the query string or the body?*

Neither. The ID belongs in the URL path. This Claude API endpoint has one path parameter, `spend_limit_increase_request_id`, which is a string holding the ID of the spend limit increase request you want to retrieve. It is the last segment of the route:

```
GET /v1/organizations/spend_limit_increase_requests/{spend_limit_increase_request_id}
```

If your ID is stored in a shell variable, the URL becomes `https://api.anthropic.com/v1/organizations/spend_limit_increase_requests/$SPEND_LIMIT_INCREASE_REQUEST_ID`. The value identifies the increase request itself, and no other path parameter is needed for the lookup.